# Worked Example: Collecting Credentials for a Zoom Chatbot

A developer is preparing a helpdesk bot on Zoom's Chatbot API, the bot-level interface, and follows the team-chat environment setup guide from the Zoom plugin for Claude (`anthropics/knowledge-work-plugins`, `partner-built/zoom-plugin`). She starts from the guide's bot-level file:

```bash
# .env file
ZOOM_CLIENT_ID=your_client_id_here
ZOOM_CLIENT_SECRET=your_client_secret_here
ZOOM_BOT_JID=v1abc123xyz@xmpp.zoom.us
ZOOM_VERIFICATION_TOKEN=your_webhook_secret_token
ZOOM_ACCOUNT_ID=your_account_id

PORT=4000
```

The client ID, client secret and account ID come from App Credentials → Development. The Bot JID is nowhere to be seen. The guide explains that an invisible Bot JID means the Chatbot feature is off, so she opens the Features tab and switches Chatbot ON.

Next comes `ZOOM_VERIFICATION_TOKEN`, which stores the webhook secret token. She cannot locate the Secret Token, which the guide ties to Team Chat Subscription being disabled. She enables it in Features → Surface. That step also adds three scopes without manual entry: `imchat:bot` (basic chatbot functionality), `team_chat:read:list_user_channels:admin` (list channels) and `team_chat:read:list_members:admin` (list members).

Before writing code she runs through the guide's verification checklist. The two chatbot items are Team Chat enabled in the Surface tab and Team Chat Subscription configured. The remaining items are a General App (OAuth) rather than Server-to-Server, a suitable App Management Type, a configured OAuth redirect URL, URLs in the OAuth allow lists, all required scopes and credentials, a `.env` file holding those credentials, and the app successfully added to her account.